**Will the tokenizer in Claude Haiku 5.5 add, rename or move any fields in the JSON that I exchange with the Claude API?**

It won't. The shape of requests and responses doesn't depend on the tokenizer, so Claude Haiku 5.5's move to the newer one (shared with Claude 4.7 and later models) leaves both structures as they were. What shifts is the counting: the same input text produces approximately 30 percent more tokens than on Claude Haiku 4.5, depending on the content.

Other Claude Haiku 5.5 changes, unrelated to the tokenizer, can still touch your code. A response can start with `thinking` blocks, so select content blocks by `type` and not by position. Manual extended thinking with `budget_tokens` returns an error, as does assistant message prefill.